Sometimes a Zoom App in Layers API camera mode should take its webview overlay off the user's camera feed while the app itself carries on running. The Zoom plugin, a partner-built plugin in Anthropic's knowledge-work-plugins repository, shows a single Zoom Apps SDK call with no arguments for this. It is the counterpart of `drawWebView` and is named `clearWebView`.

```javascript
await zoomSdk.clearWebView();
```